**Q: Solo practitioner here. I figured the litigation-legal setup would keep the corporate sections as empty placeholders in case I grow into them. Is that how it works?**

No. For the `solo` role, the cold-start-interview skill of the litigation-legal plugin (anthropics/claude-for-legal) omits the in-house reserve, ASC 450, board-memo and settlement-authority-ladder-to-GC (general counsel) sections entirely. Its reasoning is that they are not the right frame for a solo practice, and that including them as placeholders "adds noise rather than structure."

Your practice profile gets the solo structure instead: caseload, fee structure, client expectations, statute-of-limitations (SOL) tracking, retainer or contingency, and office management. On top of that come two firm-associate sections, case theory and seed brief (a prior brief that shows how you write).